**Code review flagged my Claude batch reader because it only has a success branch. What other cases does Go code need?**

Three more. "Ended" describes the batch as a whole, and individual requests in the Message Batches API can still have errored, been canceled or expired. With the Go SDK, take each `result` from `ResultsStreaming` and switch on its type:

```go
switch r := result.Result.AsAny().(type) {
case anthropic.MessageBatchSucceededResult:
    fmt.Println(result.CustomID, len(r.Message.Content))
case anthropic.MessageBatchErroredResult:
    fmt.Println(result.CustomID, r.Error.Error.Type, r.Error.Error.Message)
case anthropic.MessageBatchCanceledResult:
    fmt.Println(result.CustomID, "canceled")
case anthropic.MessageBatchExpiredResult:
    fmt.Println(result.CustomID, "expired - resubmit")
}
```

An expired request should be resubmitted. An errored one deserves a look at its error type first: `"invalid_request_error"` means the request has to be fixed before you send it again.